**Adding blocked labels to the local Microsoft 365 connector**

To block a Microsoft Purview sensitivity label for Claude Desktop through a form, open the in-app configuration window or the Enterprise Admin Console, go to **Connectors**, and open your Microsoft 365 server. Under **Sensitivity labels**, click **Add** once per label, paste the GUID into **Label GUID**, and confirm that **Effect** is `block`. Administrators who write the configuration by hand put this field inside the `managedMcpServers` entry that has `"server": "microsoft365"`:

```json
"sensitivityLabels": [
  { "labelId": "LABEL_GUID_1", "effect": "block" },
  { "labelId": "LABEL_GUID_2", "effect": "block" }
]
```